**Q: When Westlaw comes back nearly empty, `/wage-hour-qa` falls back to web search on its own, doesn't it?**

It is instructed not to. The wage-hour-qa skill in the employment-legal plugin (anthropics/claude-for-legal) has a "No silent supplement" rule. If the configured legal research tool (Westlaw, CourtListener or a firm platform) returns few or no results, Claude is to report what was found and stop, and not fill the gap from web search or model knowledge without asking. It offers four options instead:

1. Broaden the search query.
2. Try a different research tool.
3. Search the web, with results tagged `[web search — verify]`, to be checked against a primary source before relying on them.
4. Flag the question as unverified and stop.

A lawyer decides whether to accept lower-confidence sources.